Access to the read-only general ledger and subledger MCP connectors goes to a tier that is kept away from untrusted, outsider-written documents. That tier works with `Read`, `Grep`, `Glob` and `Agent` as its tool set. In the GL Reconciler managed-agent template that Anthropic publishes in the GitHub repository anthropics/financial-services, the tier with this combination of tools and connectors is the orchestrator.